**If my code validates everything, is injection solved?**

*My Claude Messages API agent uses async tools. Every risky call is checked against our approval records and an allowed list of values. I consider prompt injection handled. Am I missing anything?*

Some risk remains. With async tools, where a call is marked `status: "running"` and its result arrives later, tool output can't get past the checks in your own code. It can still change which approved step or listed value Claude uses, and when. Three practices lower that risk: treat all tool output as untrusted, have your code say where third-party text came from, and escape angle brackets in that text unless Claude must see it exactly. They reduce the risk but don't remove it.